A startup founder who does her own hiring missed a candidate meeting that her cofounder ran. She wants to read what was said, set herself a reminder to follow up, clear an old task, and check how the account's departments and extra fields are set up.

The Teamtailor plugin for Claude has tools in all three areas. Meetings are retrieved with `get_meeting_event` and `get_meeting_event_transcript`, the second being the one that names a transcript. Todos, the tasks kept in Teamtailor, are managed with `create_todo`, `complete_todo` and `delete_todo`, which cover her new reminder and the old task. Account structure is listed with `list_custom_fields` and `list_departments`. She can raise each need in a conversation with Claude once the plugin is added. It runs on her existing Teamtailor account and respects her user's permissions there.